**Change plan: replacing a shared federation rule with one per environment**

**Current state.** Staging and production workloads on Google Kubernetes Engine (GKE) with Workload Identity reach the Claude API through Workload Identity Federation (WIF). Both exchange their Google identity tokens under a single Anthropic federation rule, so revoking that rule would cut off both environments together.

**Target state.** Staging and production each have their own rule. Either can then be revoked while the other keeps working. The issuer `https://accounts.google.com` stays shared, because one issuer serves all Google Cloud surfaces.

**Steps, repeated for each environment**

1. Create a federation rule against the existing Google issuer, in the Claude Console or through the Admin API.
2. Write its `match` block for that environment alone. A rule is scoped in `match`, and the block should admit no more than the use case requires. Start with the environment's service account in `claims.sub` and `claims.email`.
3. Set `audience` to the exact value that the workload asks the metadata server for, `https://api.anthropic.com` in this deployment. Tokens minted for any other consumer are then rejected.
4. Restrict the rule to one Google Cloud project's nodes by adding a `condition`, substituting the environment's project ID:

   ```text
   claims.google.compute_engine.project_id == "my-project"
   ```

   The project pin is intended for tokens requested with `format=full`, so confirm that the workload requests them that way.
5. Give the workload the new rule's ID. The Python SDK's `WorkloadIdentityCredentials` takes it as `federation_rule_id`.
6. Run an exchange. Success returns an `access_token` that starts with `sk-ant-oat01-`. On a `401` `authentication_error`, look up the deny reason on the Claude Console's authentication history page.

**Completion.** Revoke the shared rule once both environments exchange tokens under their own rules.